**Q: What does exam-forecast actually look at in each old exam?**

For every past exam, the exam-forecast skill in Anthropic's claude-for-legal law-student plugin records seven things. Format means number of questions, length, time limit, and open or closed book. Subject coverage means which topics were tested and in what proportion. Question style may be issue-spotter, single-issue deep, policy essay, short-answer MBE-style (Multistate Bar Examination), or a mix. Fact-pattern density ranges from fact-heavy hypotheticals to sparse facts with a doctrinal focus to policy prompts with no facts. It also notes recurring traps, such as always asking about the exception rather than the rule, the policy versus doctrine ratio, and unusual structures like an essay-plus-MBE hybrid or a moot court scenario.